While scripting her company's setup, a developer at a restaurant inventory vendor stores one program name in a variable and reuses it in every AWS command. Her goal is to offer restaurant chains customer-controlled storage for retained Claude prompts and responses on Amazon Bedrock.

One variable won't do, because an Enterprise Frontier Safeguards (EFS) platform on Bedrock handles three `--program-identifier` values:

| Identifier | Account setting |
| --- | --- |
| `anthropic-efs-platform` | apply, then `--opt-in enabled` |
| `anthropic-efs` | `--opt-in disabled` |
| `anthropic-edc` (Enterprise Data Controls) | `--opt-in disabled` |

Each setting goes through the same command:

```bash
aws bedrock put-trusted-access-program-account-enrollment \
  --program-identifier anthropic-edc \
  --opt-in disabled \
  --region us-east-1
```

Disabling `anthropic-efs` and `anthropic-edc` could also end the AWS account's zero data retention, so she shouldn't run the script in an account that has zero data retention.